`bypass_root` and `sandbox_required_unavailable` are values of `startup_failure_reason`, the TypeScript Agent SDK result field (v0.3.274 or later) that names why Claude Code refused to start. `bypass_root` means bypass permissions mode was requested while running as root. `sandbox_required_unavailable` requires Agent SDK v0.3.314 or later and means the sandbox can't start in a session that requires it, such as one with `failIfUnavailable` on. The text in the result's `errors` array can then end with:

```text
Set sandbox.failIfUnavailable=false to allow unsandboxed execution.
```